A QA engineer set a plugin to `false` under `enabledPlugins` in `~/.claude/settings.json`, restarted Claude Code, and found its commands still available. She checked the file twice for typos.

Her entry is being outranked by a `true` in a settings source with higher precedence. Claude Code reports which one. In `claude plugin list` and in `/plugin`, the plugin's row carries a message like this:

```
Disabled in ~/.claude/settings.json but still loads — project settings enable it, which overrides your user setting
```

The source it names is one of four:

* `project`, for `.claude/settings.json`
* `project, gitignored`, for `.claude/settings.local.json`
* `cli flag`
* `managed`

When the answer is `project`, she can set the id to `false` in `.claude/settings.local.json`. When it is `managed`, no other source overrides the value.